Is Managed Agents reachable from C#? Yes, in beta. Anthropic's official C# SDK supports it, and the calls are grouped under the `Beta` property of the client. Environments are handled through `client.Beta.Environments`, sessions through `client.Beta.Sessions`, and agents through `client.Beta.Agents`, with further related namespaces alongside these three.